Factory connects to outside tools and can be deployed in several kinds of environment, according to its Claude Marketplace listing. The tools it names are Jira, Notion, Slack and GitHub, followed by "and more." For deployment, the listing says "Deploy anywhere" and names local deployment, the cloud and CI/CD (continuous integration and delivery or deployment pipelines), again with more beyond those. Factory is an autonomous software engineering platform powered by Claude.